The Seamless plugin in the Claude marketplace on claude.com lists tools for email drafts, templates and tasks. Its email draft tools are `create_email_draft` and `get_email_draft`, and its template tools are `create_template` and `delete_template`. Three tools concern tasks: `create_task`, `delete_task` and `execute_task_action`. Seamless.ai is described in the listing as connecting prospecting, outreach, and campaign management for B2B companies.